Tokens that would cost $10 USD at standard rates cost $11 when a Claude Managed Agents agent is held to US inference. Each session running that agent has its tokens billed at 1.1x, matching what the Messages API charges for US-only inference. The configuration responsible is `model.inference_geo` with the value `"us"`, and the pricing rule it switches on is known as the data residency multiplier.